Turning an API spec into Drift test cases is the job of two skills in Swagger Contract Testing, a Claude marketplace plugin, and the choice between them depends on the spec format. Someone who wants to scaffold, write or generate Drift tests from an AsyncAPI 3.x spec is served by asyncapi-parser. For an OpenAPI spec, including a complex one, the skill to use is openapi-parser.